Fearing that a new network layer would silence his request logs, the developer of a sheet-music practice coach copied his print statements into the replacement HTTP client. Now every Claude request is logged twice.

The copies are unnecessary. His original logger is Anthropic SDK middleware, and a custom HTTP client does not bypass it. Middleware has a "before" part, ahead of the call that forwards the request, and an "after" part. The HTTP client, custom or not, is handed the request only once every middleware has finished its "before" part.

```python
def logging_middleware(request: APIRequest, call_next: CallNext) -> APIResponse[Any]:
    print(f"-> {request.method} {request.url}")
    response = call_next(request)
    print(f"<- {response.status_code}")
    return response

client = Anthropic(http_client=coach_http, middleware=[logging_middleware])
```

In this Python example, `coach_http` is his HTTP client. The `->` line prints before `coach_http` receives anything, once for each attempt, including the SDK's automatic retries.